Election night brings a burst of sessions to a polling firm's chart-drawing agent, and the operator lists everything that could stop new ones from starting. The container registry is on that list, even though the nodes already hold the sandbox image.

The worry is justified. By default, sandboxes in self-hosted Claude Managed Agents on Kubernetes can't start while your registry is down. Setting `image.pullPolicy` to `IfNotPresent` in `cma-values.yaml` lets them use images that are already on the nodes:

```yaml
image:
  registry: us-docker.pkg.dev/my-project/cma
  pullPolicy: IfNotPresent
```

The policy changes how the firm must handle builds. Under `IfNotPresent`, a tag must never be reused. If the operator rebuilds the sandbox image and pushes it under a tag that nodes already have, those nodes keep running the old image.